**Visibility in a Claude Enterprise rollout**

Visibility is the part of a Claude Enterprise rollout that shows whether the other configuration decisions are working. It has three pieces. The Compliance API records conversation content along with audit log events. OpenTelemetry export reports how the Claude surfaces are running. Retention sets how long content is kept. With these in place, an organization can answer after-the-fact questions with evidence, such as which members touched a particular account, what Claude produced in a sensitive conversation, and how long that conversation is kept.